Someone who wants to work with Loops while staying inside Claude has an entry in the Claude marketplace aimed at that purpose. Its listing says the user simply tells Claude what they want to do, and the work happens without leaving Claude. That entry is the Loops plugin, found at claude.com/marketplace/plugins/loops under the tagline "Run Loops with Claude".